**Is the `id` in the tunnel token response my tunnel's ID?**

*I called the reveal endpoint and stored the `id` from the response, thinking it was a permanent ID for my tunnel. Was that wrong?*

Yes, that field refers to the token. In the `BetaTunnelToken` object that the Claude API's Tunnels API returns from `POST /v1/tunnels/{tunnel_id}/reveal_token`, `id` is a string that serves as a stable identifier for the current connector token value. It changes when the token is rotated, so a different `id` on a later call tells you a rotation happened. The tunnel's own ID is the `tnl_...` value you put in the path. The Tunnels API is in research preview, requires the `anthropic-beta: mcp-tunnels-2026-06-22` header, and may change without a deprecation period.